Airtable pairs structured data with what its Claude plugin listing calls "multiplayer visual surfaces," meaning surfaces that humans and agents share. The listing, which appears in the plugin marketplace on claude.com, names five of them: grid, kanban, calendar, gallery and timeline. The description offers this combination as part of Airtable's role as a database and operations layer for agents.